The stakeholder-summary skill in the commercial-legal plugin of Anthropic's claude-for-legal repository requires that any contract clause quoted in a business summary appear as its full conditional sentence, never a truncated version. Dropping the condition misrepresents what the term does. The skill's example is the clause "Except as expressly provided in the Order Form, renewal of promotional or one-time priced subscriptions resets to list price," which means something different from the shortened "renewal resets to list price."